The principal in a trust policy reads `:root` for an outside AWS account, and an engineer at a school-bus routing company takes that to mean anyone in that account can get in. The policy belongs to the five retained-data roles of an Amazon S3 bucket held for Enterprise Frontier Safeguards (EFS) on Claude Platform. Their names are `anthropic-efs-<role_digest>-` (20 characters specific to the bucket) followed by `ingest`, `read`, `maintenance`, `media-erasure` or `verify`.

A caller must meet four conditions together to assume one:

- `aws:PrincipalOrgID`: it is in Anthropic's AWS organization.
- `aws:PrincipalArn`: it matches `anthropic-storage-broker-*` in Anthropic's AWS account.
- `sts:ExternalId`: it presents the bucket's external ID, built from `organization_id` and any `user_profile_id`.
- `sts:SourceIdentity`: it sets a purpose label listed for that role, such as `anthropic-efs-purge` for `media-erasure`.

A separate trust statement grants `sts:SetSourceIdentity` under the same conditions, minus the external ID.